**One request, traced turn by turn through a Claude tool loop**

This trace follows a Python program that calls the Claude API with `claude-opus-5-6` and a tool named `list_calendar_events`, which takes a `date`. The user asks what is scheduled on March 30 and March 31, 2026.

*First call.* The program sends `tools` and the user message. Suppose the response has `stop_reason: "tool_use"` and two `tool_use` blocks, one per date. A `tool_use` block is Claude's request to run a tool. It holds the tool name, a unique `id` and the structured `input`. Several such blocks in one response are parallel tool calls.

*Between calls.* Running the tools is the program's job. It walks through all of `response.content` and writes one `tool_result` block, the answer that travels back to Claude, for each request. Here `run_tool` is the program's own function for executing a tool by name.

```python
tool_results = []
for block in response.content:
    if block.type == "tool_use":
        result = run_tool(block.name, block.input)
        tool_results.append(
            {
                "type": "tool_result",
                "tool_use_id": block.id,
                "content": json.dumps(result),
            }
        )

messages.append({"role": "assistant", "content": response.content})
messages.append({"role": "user", "content": tool_results})
```

Both requests name the same tool, so the name cannot tell the two answers apart. The `tool_use_id` field does: the March 30 result carries the `id` of the March 30 call, and the March 31 result carries the other one. The history grows by exactly two messages, with the assistant content first and then one user message that contains both results.

*Second call.* The program sends the longer `messages` list and reads `stop_reason` again. Another `"tool_use"` would start a further round of running tools and calling the API. Any other value ends the loop, and the program prints the text block from that last response.